Anthropic's Small Business plugin can be installed in two places. In Cowork, it is installed from claude.com/plugins. In Claude Code, installation takes two commands run in order: the first adds the anthropics/knowledge-work-plugins marketplace, and the second installs the plugin from it under the identifier `small-business@knowledge-work-plugins`.

```bash
claude plugin marketplace add anthropics/knowledge-work-plugins
claude plugin install small-business@knowledge-work-plugins
```